An operations administrator has inherited a workspace where colleagues uploaded several packaged workflows for Claude. The only record is a hand-kept spreadsheet of names and IDs, and he suspects that it is out of date.

Those packages are custom skills, and they can be listed directly. The Claude Cookbook notebook "Building custom Skills for Claude" (October 15, 2025) uses its own Python helper, `list_custom_skills(client)`, to fetch all custom skills in a workspace:

```python
my_skills = list_custom_skills(client)

for skill in my_skills:
    print(skill["display_name"], skill["skill_id"])
    print(skill["latest_version_id"], skill["created_at"])
    if skill.get("updated_at"):
        print(skill["updated_at"])
```

Each entry gives him the readable `display_name`, the `skill_id` that requests reference, the current version in `latest_version_id`, and the creation time in `created_at`. The `updated_at` field may be absent, so the notebook reads it with `.get()` and prints it only when it has a value.